**Go and C# side by side: where the memory methods match and where they differ**

The Go and C# SDKs look almost alike when they work with memories in a Claude Managed Agents memory store, the beta feature that preserves an agent's information across sessions. Both start from `client.Beta.MemoryStores.Memories`, yet two of the three method names below are different.

| Operation | HTTP request | Go | C# |
|---|---|---|---|
| Create | `POST /v1/memory_stores/{memory_store_id}/memories` | `client.Beta.MemoryStores.Memories.New()` | `client.Beta.MemoryStores.Memories.Create()` |
| Read | `GET /v1/memory_stores/{memory_store_id}/memories/{memory_id}` | `client.Beta.MemoryStores.Memories.Get()` | `client.Beta.MemoryStores.Memories.Retrieve()` |
| Update | `POST /v1/memory_stores/{memory_store_id}/memories/{memory_id}` | `client.Beta.MemoryStores.Memories.Update()` | `client.Beta.MemoryStores.Memories.Update()` |

Go uses the short verbs `New` and `Get`, while C# spells out `Create` and `Retrieve`. Update has the same name in both, and both languages capitalize the fields as `Path` and `Content`.

The behavior does not depend on the language. A read returns the latest version of the memory with its full content. An update targets a memory by ID and can change the content, the path, or both. Changing the path renames the memory, so moving a memory to `/archive/2026_q1_formatting.md` needs only a new `Path`.

The other SDKs follow the C# verbs in lowercase. Reading a memory is `client.beta.memoryStores.memories.retrieve()` in TypeScript, `client.beta().memoryStores().memories().retrieve()` in Java, `$client->beta->memoryStores->memories->retrieve()` in PHP and `ant beta:memory-stores:memories retrieve` on the command line. Creating one is `client.beta.memory_stores.memories.create()` in Python and Ruby, and `client.beta().memory_stores().memories().create()` in Rust.